**Worked example: preparing a meeting with the Microsoft 365 connector for Claude**

A user with a work account asks Claude to find a supplier's recent emails in a shared team mailbox and suggest a time to discuss them with a colleague. The connector's read-only tools map to the task as follows, each with its main Microsoft Graph permission.

1. `search_people` finds the colleague by name or email address (People.Read). `get_me` reads the signed-in user's own profile (User.Read).
2. `outlook_email_search` searches email with sender and date filters. The user's own mail needs Mail.Read, and the shared mailbox needs Mail.Read.Shared. The user must already have delegate access to it in Microsoft 365, either full access or folder-level delegation, and the connector's access to it stays read-only.
3. `read_resource` opens a message by URI. The same tool reads files, SharePoint pages, calendar events, Teams messages, and meeting transcripts, and its permission depends on what it reads.
4. `outlook_calendar_search` looks up events with Calendars.Read, or Calendars.Read.Shared for shared calendars.
5. `outlook_find_available_time` finds open times for a meeting with other people, and `find_meeting_availability` finds available meeting times. Both use Calendars.Read.Shared.

Tools that handle dates or times also use MailboxSettings.Read for the user's time zone, when that permission is granted.

Suppose an older message the user remembers doesn't appear. If it lives in the user's separate Online Archive (In-Place Archive) mailbox, email search doesn't reach it. To check for a missing permission instead, `get_granted_scopes` lists the Microsoft Graph permissions the connector has for the signed-in user, and it needs no permission of its own.